Kwame maintains automation for a university research lab. One of his CI steps asks an AI coding tool a narrow question about the repository, and he wants a cap on how many rounds of conversation the step may take.

The Claude Code Base Action, a GitHub Action that runs Claude Code, limits the number of conversation turns through the `--max-turns` flag. Because it is a Claude Code CLI flag, it goes inside the `claude_args` input. The README's example sets the limit at five:

```yaml
- name: Run Claude Code with limited turns
  uses: anthropics/claude-code-base-action@beta
  with:
    prompt: "Your prompt here"
    claude_args: |
      --allowedTools "Bash(git:*),Read,Glob,Grep"
      --max-turns 5
    anthropic_api_key: ${{ secrets.ANTHROPIC_API_KEY }}
```

Kwame adds the `--max-turns` line to his own block and picks the number that suits his task.